**Setting aside a finished Claude project**

When work on a Claude project wraps up and it should drop to the bottom of the projects list, the action starts from inside the project. After opening it, the user finds the "..." button, shown as three dots at the upper right, clicks it, and gives confirmation. That sequence archives the project, with its members, permission levels, and project knowledge all preserved.